**Q: My understanding is that CLUE limits which tools and data Claude can touch but doesn't script the investigation itself. Correct?**

That is correct, and Anthropic presents it as the key insight of its Detection Platform Engineering team. In CLUE (Claude Looks Up Evidence), the team's detection and response platform, Claude is given boundaries of two kinds: what tools it can use and what data it can access. The strategy, meaning how Claude goes about the investigation, is left open. The team reached this view after debating how much to constrain Claude's investigation paths. According to Anthropic, the insight shapes where the team is taking CLUE next, and the directions it describes include proactive hunting, learning from stored investigation transcripts and embracing non-determinism.